Both the legacy Workbench in the Claude Console (platform.claude.com/workbench) and the experimental prompt tools APIs were given the same end date, August 17, 2026, in an announcement on July 17, 2026. The prompt tools generated, improved, and templatized prompts through these endpoints:

```text
/v1/experimental/generate_prompt
/v1/experimental/improve_prompt
/v1/experimental/templatize_prompt
```

After their removal, requests to any of the three return an error.